**How to summarize an uploaded PDF with the Claude Files API in Python**

This walkthrough uploads a PDF once, asks `claude-opus-5-6` for a summary through the Messages API, inspects the stored file, and removes it. It uses the Anthropic Python SDK.

Start with the upload and keep the `id` from the response. That value becomes the `file_id` in every later step.

```python
import anthropic

client = anthropic.Anthropic()

uploaded = client.files.upload(
    file=("document.pdf", open("/path/to/document.pdf", "rb"), "application/pdf"),
)
file_id = uploaded.id
```

Next, build a user message with two content blocks: a `text` block holding the instruction and a `document` block pointing at the stored PDF. The `title`, `context` and `citations` fields are optional. Here `title` names the document, `context` describes it, and `{"enabled": True}` enables citations.

```python
response = client.messages.create(
    model="claude-opus-5-6",
    max_tokens=1024,
    messages=[
        {
            "role": "user",
            "content": [
                {"type": "text", "text": "Please summarize this document for me."},
                {
                    "type": "document",
                    "source": {"type": "file", "file_id": file_id},
                    "title": "Product manual",
                    "context": "Setup guide for the new release",
                    "citations": {"enabled": True},
                },
            ],
        }
    ],
)
print(response)
```

The PDF itself is not sent again, because the request refers to the stored copy. To look up information about that copy, call `retrieve_metadata` with the same identifier. When the file is no longer needed, `delete` removes it from your workspace.

```python
file = client.files.retrieve_metadata(file_id)
print(file)

client.files.delete(file_id)
```